**The adjacency rule for `tool_use` and `tool_result` messages**

The adjacency rule in the Claude API requires that the `user` message with `tool_result` blocks come directly after the `assistant` message with the matching `tool_use` blocks. No other message is permitted in the gap between Claude's tool request and the application's answer. Async tools modify the rule only in part: a call's first `tool_result` block must still follow immediately, while any later blocks for the same call are placed in later messages.